**Catching Claude API errors by type in C#**

Every failure in a pizza shop's order-taking bot shows customers the same "Something went wrong" message. The owner asks the C# developer to tell apart a busy Friday night that hit a rate limit from a server-side error, so that the logs and the customer messages can differ.

The Anthropic C# SDK has dedicated exception classes, collected in one namespace:

```csharp
using Anthropic.Exceptions;
```

Among its classes are `AnthropicApiException`, `AnthropicRateLimitException` and `Anthropic5xxException`. With the import in place, the bot can name the specific case in a `catch` clause:

```csharp
catch (AnthropicRateLimitException)
{
    // tell the customer the bot is busy
}
```

A similar clause for `Anthropic5xxException` handles 5xx responses. These classes come from `Anthropic.Exceptions`, a separate import from `using Anthropic;`, which provides `AnthropicClient`.